The connection to megascenes.com in the MegaScenes Image Generator plugin comes from a connector packaged with it. That plugin, found in the Claude plugin marketplace, is for shape illustration, meaning the assembly of modular pattern tiles from explicit shapes, repetitions, layout and palette. Its listing describes the included item with the words "Connects to megascenes.com" and names it Image Generator Megascenes.